**Q: What's the recommended way to retry when Zoom rate-limits my Team Chat app?**

Use exponential backoff, where each wait is twice the previous one. The Team Chat troubleshooting guide in the partner-built Zoom plugin (anthropics/knowledge-work-plugins) gives this function:

```javascript
async function retryWithBackoff(fn, maxRetries = 3) {
  for (let i = 0; i < maxRetries; i++) {
    try {
      return await fn();
    } catch (error) {
      if (error.status === 429) {
        const delay = Math.pow(2, i) * 1000;
        await new Promise(resolve => setTimeout(resolve, delay));
      } else {
        throw error;
      }
    }
  }
  throw new Error('Max retries exceeded');
}
```

When `error.status === 429`, it waits `Math.pow(2, i) * 1000` milliseconds and tries again. Any other error is rethrown immediately. Once the retries run out, with `maxRetries` defaulting to 3, it throws 'Max retries exceeded'.